**Q: If I take the shell away from Claude Code on Linux, can Claude still search my code?**

Yes. On macOS, Linux, and WSL, Claude normally searches by running `find` and `grep` through the `Bash` tool, and the dedicated Glob and Grep tools are left out of the default set. When `Bash` is removed from the session, Claude Code brings those two tools back, so Claude can find files by name pattern with Glob and search their contents with Grep.

Any of three mechanisms for removing `Bash` has this effect:

- a permissions deny rule
- the `--disallowedTools` flag
- the `--restricted` flag

```
claude --disallowedTools Bash
```